To manage folders of Zoom Rooms background images, an app uses `zoom_rooms:write:background_library_folder:admin` to add one, `zoom_rooms:update:background_library_folder:admin` to change one and `zoom_rooms:delete:background_library_folder:admin` to remove one. Getting a folder or listing folders takes `zoom_rooms:read:background_library_folder:admin`. The granular OAuth scopes reference in the Zoom plugin (anthropics/knowledge-work-plugins) lists these four as dedicated scopes for Zoom Rooms Background Image Library Folders.